A team migrating a museum's collection records runs a long workflow on Claude Fable 5. They want the agent to ask before wiping a table but to continue through ordinary steps, and they have started drafting a catalog of every situation that deserves a stop.

That catalog is unnecessary. Claude Fable 5 follows instructions strongly enough that a short checkpoint instruction, meaning a rule about when to pause for a person, covers long-running workflows:

```text
Pause for the user only when the work genuinely requires them: a destructive or irreversible action, a real scope change, or input that only they can provide. If you hit one of these, ask and end the turn, rather than ending on a promise.
```

Wiping a table falls under the first of the three conditions. When one applies, the instruction has Claude Fable 5 put its question to the user and finish the turn there.